A law student in Taipei is writing a paper on an article of a statute that has been rewritten several times. She needs each earlier wording, the reason lawmakers gave for changing it, and the way courts have treated it. Twinkle Hub, an open data service in the Claude marketplace, holds this kind of material for Taiwan. Its coverage includes statute law with full amendment history, together with the legislature's stated reasoning for each change. On the judicial side it includes court judgments, constitutional interpretations and precedents. She can trace the article through its amendments, read the stated reasoning at each step, and then query the judgments. Twinkle Hub is independent, and for anything with legal effect the originating agency's published document governs.